**One backup ID for a mixed Fable and Opus workload**

A team sends Claude API traffic to Claude Opus 5, Opus 5.5 and Opus 5.6, and to Claude Fable 5, Fable 5.1 and Fable 5.2. It wants a single model ID that may take over refused requests from all six. Only `claude-opus-4-8` qualifies, since Claude Opus 5 permits nothing else. If Claude Opus 5 were not among the requested models, `claude-opus-5` would also work, as it is a permitted fallback for the other five.